**The governing reference in a portfolio rebalance review**

The portfolio-rebalance-review skill, part of Anthropic's Claude for Financial Advisors plugin for Claude Cowork, does not let a drift, risk or concentration figure stand alone. Its instructions require Claude to pair each such figure with a governing reference, meaning the standard that the figure is measured against.

The skill ranks the possible references. First comes the band in the client's IPS (investment policy statement). Next is the risk profile of the model portfolio assigned to the household. Third is a risk tolerance that the household has actually stated, captured in meeting notes by the meeting-intelligence tool or the CRM. When none of the three is on file, Claude is to write "no stated reference on file" rather than show the figure bare or invent a reference for it.

A captured tolerance is weaker than a policy document, so it is quoted as stated, with its date. Its form decides its use. A tolerance with numbers, such as "keep equity under 70%", can be measured against. A word such as "conservative" offers no band, so it sits beside the figure as quoted context, no verdict is computed from it, and the advisor makes the call.

The reference is named once, exactly as the Data Note of the drift analysis labels it. That same string then appears in the Step 2 tables, the Step 5 memo and the Step 6 Executive Summary, which keeps a figure and its reference from drifting apart between sections.

Framing is limited to within or outside the reference, never good or bad, because the skill takes no suitability position. The Executive Summary, the notes and the chat reply describe and do not characterize, although the Executive Summary still has to say what matters most.